**Q: I'm new to all this. The Chameleon Control plugin lists something called "control". Going by the name, I assume it's the part that lets Claude operate our heating. Have I got that right?**

No, the name is misleading you. Chameleon Control, the Claude marketplace plugin for Chameleon customers in the European Union, is read-only, and `control` is a skill within it that deals with two how-to topics. One is how to answer questions about Chameleon projects, buildings, apartments, controllers, heating zones and meters using the Chameleon Control connector, the plugin component that connects to ai.chameleon-smarthome.com. The other is how to connect that connector. Heating zones do appear among the six subjects that the skill covers, but as something to answer questions about.